Two overlapping requests to the Claude API's Create a Message endpoint cannot both continue a Thread from one `previous_message_id`. While one is still running, the other is rejected with a 400. The rejected caller can let the running request finish and build on the `id` of its response, or resend the whole conversation with `thread: {"type": "create"}`. The error code is `thread_continue_in_flight`.